Before any message text appears, a business owner reviewing outreach drafted by Claude is meant to see three things: who it is for, what voice it was written in, and what it is grounded in. A sample version with made-up names reads:

```
## Outreach — Ridgeline Property Group (Dana Whitfield)

Voice: Matched to your profile — short sentences, "Straight answer," "Thanks, Ray."
Hook:  Permit filed for the Kellogg Street building, Mar 14 (county records).
```

If a voice profile was just built, the Voice line says that instead. This opening is set by the outreach-composer skill's output template in Anthropic's Small Business plugin.